**Design note: reporting results for a RAG pipeline built on Claude**

*Context.* The pipeline follows the Claude Cookbook's guide to retrieval augmented generation (RAG): it retrieves documentation chunks and gives them to Claude to answer a question. The report needs one summary figure for retrieval and one for final answers.

*Retrieval summary: F1 score.* Precision is the share of retrieved chunks that are relevant, and recall is the share of relevant chunks that are retrieved. F1 merges them as a harmonic mean, 2 × (Precision × Recall) / (Precision + Recall). It suits cases that call for a single metric, especially where class distributions are uneven or where both false positives and false negatives carry weight. The guide's Python code derives it from the averaged values:

```python
f1 = (
    2 * (avg_precision * avg_recall) / (avg_precision + avg_recall)
    if (avg_precision + avg_recall) > 0
    else 0
)
```

*Caveat.* F1 runs from 0 (worst) to 1 (perfect precision and recall) and tends toward whichever input is lower. The guide's system retrieves a minimum of 3 chunks per query, a choice that favors recall over precision and may affect precision scores. When precision is the smaller number, it pulls F1 down: precision of 0.4 with recall of 0.8 gives an F1 of about 0.53, not the arithmetic average of 0.6. The report therefore prints precision and recall next to F1.

*Answer summary: End-to-End Accuracy.* This figure is the fraction of questions answered correctly. Grading is done by an LLM-as-judge, a model that assesses generated output. The guide assigns the job to Claude Sonnet 5.5, which determines whether each generated answer is correct given the question and the ground truth answer.